A finance controller learns that staff will soon have Claude running many threads at once from one conversation. He asks whether this means a new price, whether the company's spending caps still hold, and how the usage will be categorized.

The feature is the new version of Claude projects, in public beta on Team and Enterprise plans. Prices don't change on either plan. Spend limits apply to projects, and so do admin model settings.

Use is billed by where the project was created. A project created from the Chat tab is billed as Cowork, and one created from the Code tab is billed as Claude Code. If an analyst starts a project from the Chat tab and a developer starts one from the Code tab, the controller should expect Cowork and Claude Code billing respectively.